Claude Platform's tool search tool is one way to shrink the share of the context window that tool definitions occupy. A context window is all the text a Claude model can reference while generating a response, and the tool definitions in a Claude API request count toward it alongside the system prompt and every message. By deferring tool definitions, the tool search tool leaves more of that space for conversation history and output. It is an option among others for managing tool context.